**Headers for Pause Deployment**

The Claude API's Pause Deployment endpoint (`POST /v1/deployments/{deployment_id}/pause`, Managed Agents beta) accepts three headers, all optional: `anthropic-version`, a string; `anthropic-beta`, an array of beta names; and `anthropic-workspace-id`, a string. Anthropic's example requests for the endpoint set the first two like this:

```
anthropic-version: 2026-10-21
anthropic-beta: managed-agents-2026-04-01
```